Transfers of 100,000 euros were made through AI agents at a financial institution whose team had guessed that customers would perhaps begin with very low amounts. The customer still gives final approval before any money moves. The institution is Qonto, whose agents run their most complex work on Claude, and the observation comes from Sophie Cornay of its AI Lab. She described the team as quite surprised and summed up the behavior this way: "when they trust, they just do it." Anthropic published her remarks in its Qonto customer story.